A truncation guard that accepts only `tool_use` is too strict for the Claude beta tool runner streaming in TypeScript, because it would throw on a turn that merely paused. Such a turn has not had its tool input cut off, and `@anthropic-ai/sdk` 0.121.0 and later pick it up again automatically. The guard on turns containing a tool call therefore admits a second safe `stop_reason` value, `pause_turn`.